**Seeing and freeing the disk space that Claude Desktop uses**

*Q: My laptop is nearly full and I suspect my old Cowork tasks are part of it. Is there somewhere in Claude Desktop that shows what it's taking up?*

There is: Storage, in Settings. Claude Desktop v3.1623.0 (2026-10-20) added it to show the disk space Claude uses and to free space by removing inactive Cowork tasks and Code sessions. A low disk space warning opens it, and so does typing `/storage` in Cowork or Code.

That release didn't include third-party deployments. They received Storage in v3.6556.1 (2026-10-22), under Settings > This computer > System. There it deletes inactive chats and Cowork tasks and cleans up inactive Code sessions, and it opens from the low-disk-space warning or with `/storage` in Chat, Cowork and Code.